**Q: On Windows, Claude Code told me my plugin's installed copy "could not be replaced" and that the new copy was discarded. Have I lost the plugin?**

You haven't. This wording appears on Windows when another program holds the installed copy of the plugin while Claude Code is running an install. The message says that copy `could not be replaced` and adds `It was not replaced and the new copy was discarded`.

What got thrown away is the freshly downloaded copy. The version you had before is still installed. To complete the install, close other Claude Code sessions, editors, and terminals that are using the plugin's folder under `~/.claude/plugins/cache`, then run the install again.